**1%-5% of the context window as a switching point in MCP**

A value such as 1%-5% of the context window is the example range for deciding when a Model Context Protocol (MCP) client changes how it handles tools. Below the chosen percentage, the client goes on loading tool definitions in the ordinary way. When the definitions reach it, the client changes over to on-demand loading, called progressive discovery. Setting this percentage-based threshold is the recommended way for MCP clients to determine when to switch, and the range is an example.